A subtitle-cleanup service on Claude Opus 5 has two independent switches in its admin panel: one turns reasoning off, and one picks the effort level. Some combinations fail with a 400, and the developer wants to know which.

On Claude Opus 5, the Claude API accepts `thinking: { type: "disabled" }` only at effort `high` or lower, which means `low`, `medium`, or `high` in `output_config.effort`. Pairing disabled thinking with `xhigh` or `max` returns a 400. This fragment of a TypeScript SDK request is valid for that model:

```typescript
thinking: { type: "disabled" },
output_config: { effort: "high" },
```

The panel should hide `xhigh` and `max` whenever reasoning is off. The rule does not extend to Claude Opus 5.5, Claude Opus 5.6, or Claude Sonnet 5.6, which reject `{ type: "disabled" }` at every effort level.